While a thread in his Claude project refactors billing code, Darius wants to see which outside services it can call, and he'd like to take the calendar away from just this task.

In Projects (public beta on Pro, Max, Ultra, Team and Enterprise), threads running as cloud sessions get their MCP tools from connectors, the MCP servers connected to a claude.ai account. To see what a running cloud thread has at claude.ai/code, Darius opens the thread and selects **Connectors** from the **+** menu beside its message box.

The off switch reaches further than he intends. Turning a connector off there removes it from that thread and also saves the choice as his account default. New threads and claude.ai chats then start without the calendar connector until he turns it back on. If he switches it off for this task, he needs to turn it on again afterward.